**How big does a Claude resumption token get, and does it eat into my payload allowance?**

It has no fixed size, and yes, it counts. In Resumable Messages, a Claude API beta (header `resumption-2026-10-08`), the resumption token that continues a stopped turn grows with the incomplete block. Don't put it in a database column or a header that has a size limit.

The token counts toward the request size limit. When you call Claude through a cloud platform that supports the feature, such as Amazon Bedrock or Microsoft Foundry, it counts toward that platform's request size limit. A response whose resuming request wouldn't fit in the limit gets no token at all.